Finding out which signers are still outstanding on a signature request, reminding them, and then collecting the signed copy with its Certificate of Completion are three follow-up tasks that Claude can carry out in a chat. All three become available when the user connects Lumin, the plugin on the Claude marketplace that handles agreements and e-signatures through to completion.